A `result` of `failed` on a `span.outcome_evaluation_end` event in Claude Managed Agents (beta) means the rubric does not apply to the deliverables. The rubric is the markdown list of criteria that the grader scores, and one way it can fail to apply is when it contradicts the outcome's description. The session transitions to `idle` after this result.